"Where does the data go afterward?" asks the manager of a ferry operator's timetable-drafting assistant. Her developer is about to change one workspace setting so that the company's Amazon S3 bucket stops receiving Claude's safety data, and he has described it as a simple change of address.

It does more than that. In the Claude Admin API, giving `inference_data_privacy.safeguards_storage` the type `internal` takes the workspace off Enterprise Frontier Safeguards (EFS), which is in beta. New Sealed Safety Data from that workspace then lands in Anthropic-managed storage. There is one exception: a workspace that returns to Legacy Zero Data Retention (ZDR).

Timing matters as well. A detach doesn't take effect right away, so the switch to Anthropic-managed storage begins only once the change has taken effect. The bucket and Anthropic's access to it should stay in place in the meantime.